A nightly import job at a lab network sometimes runs twice, and each rerun adds duplicate patients. Omar, who owns the job, wants a request that adds a patient only when that patient is not already on the server.

FHIR calls this conditional create, and the fhir-developer skill in Anthropic's Claude for Healthcare plugin describes it with the `If-None-Exist` header. The client puts a search criterion in the header, for example an identifier written as system and value:

```
If-None-Exist: identifier=http://mrn|12345
```

There are two outcomes. If a match exists, the server returns the existing resource with status 200. If nothing matches, the server creates a new resource and returns 201. Omar adds the header to each create request, and his log can tell the cases apart by status: 201 for a new patient, 200 for one already stored.